`capabilities.thinking.types.disabled` was added to the Claude Models API on October 5, 2026. It reports, model by model, whether the setting that turns thinking off is accepted. That setting looks like this in a request:

```json
{"thinking": {"type": "disabled"}}
```

The field is returned by `GET /v1/models`, which lists models, and by `GET /v1/models/{model_id}`, which describes one.